**Q: Is MCP run by some informal group, or does it have actual rules about how decisions get made?**

It has actual rules. The Model Context Protocol (MCP) project follows a formal governance model, and that model has two stated goals: decisions should be made transparently, and the community should be able to participate. The governance model describes how the project is organized and how decisions are reached. In practice that covers things like a defined set of roles (Contributors, Maintainers, Core Maintainers and Lead Maintainers), the licenses that contributions use, and a requirement that maintainer decisions be recorded where they can be seen. If you are deciding whether to get involved, the governance page at https://modelcontextprotocol.io/community/governance is where the structure is laid out.